**Delete File across four platforms (Claude API)**

Delete File has curl examples for the direct Claude API, Claude Platform on AWS, Google Cloud (Anthropic managed) and Microsoft Foundry. Each uses `-X DELETE`, a URL ending in `/v1/files/$FILE_ID` and the header `anthropic-version: 2026-10-21`. Host and authentication differ:

| Platform | Host | Authentication |
|---|---|---|
| Direct API | `api.anthropic.com` | API key as bearer token |
| Claude Platform on AWS | `aws-external-anthropic.$AWS_REGION.api.aws` | AWS SigV4 signing |
| Google Cloud (Anthropic managed) | `claude.googleapis.com` | gcloud access token as bearer token |
| Microsoft Foundry | `$ANTHROPIC_FOUNDRY_RESOURCE.services.ai.azure.com` | `api-key` header |